ZSky is a plugin listed on the Claude marketplace, at claude.com/marketplace/plugins/zsky. Its stated job is finishing images that a user already has, and the work is done inside Claude. The listing opens with the line "Finish the images you already have, in Claude," which sets out the plugin's scope: it starts from existing pictures and turns them into finished deliverables such as thumbnails, ad sets and resized files.